Priya is building a bookkeeping assistant for small cafés on Claude Managed Agents (beta). She knows which tools it should have, but she has been hunting for a separate settings call to make after the agent exists.

She can state the tools in the request that creates the agent. The body of `POST https://api.anthropic.com/v1/agents` carries a `tools` array at the top level, next to `name` and `model`. With cURL, and the `anthropic-beta: managed-agents-2026-04-01` header, the body looks like this:

```json
{
  "name": "Cafe Bookkeeper",
  "model": "claude-opus-5-6",
  "tools": [
    {
      "type": "agent_toolset_20260401",
      "default_config": { "enabled": true, "permission_policy": { "type": "auto" } },
      "configs": [
        { "name": "web_fetch", "enabled": false },
        { "name": "web_search", "enabled": false }
      ]
    }
  ]
}
```

The three fields are siblings, so `tools` is not nested under anything else. Once the agent exists, Priya starts a session (a run of that agent) that refers to it by ID.